When writing an Anthropic federation rule for an AKS pod that uses Entra Workload Identity, match the claims of the Microsoft Entra access token, since the rule does not see the token Kubernetes projects into the pod. The workload obtains the Entra token by redeeming the projected one at `https://login.microsoftonline.com/<TENANT_ID>/oauth2/v2.0/token` through a federated `client_credentials` grant. It then supplies the result to the Anthropic SDK as the identity token for the Claude API. These two steps together form the two-hop exchange.